An operations manager at a growing company noticed that her staff were spending more of each week sorting paperwork, pulling details out of files and translating letters, and she wondered whether other fast-growing firms had hit the same wall. Anthropic's customer story about the digital bank N26 describes that pattern. As N26 rapidly scaled its customer base across multiple European markets, many essential processes remained manual, document-heavy and time-consuming. Teams spent more and more time on four kinds of work: document classification, information extraction, translation, and drafting materials based on complex multilingual sources. The rising volume of customer interactions created bottlenecks that affected both customer experience and internal efficiency. N26 needed to fundamentally re-engineer these workflows so that service quality could keep pace with growth, and it selected Claude for that work.